The Publishing setting determines whether people in a Claude organization can publish to the directory of skills, connectors, and plugins. It is found in Organization settings > Plugins & skills, in the "Policy" tab. An organization owner who sets Publishing to either Open or Requires review lets people in the organization publish skills to the directory.